Shopify's engineers tested Claude Opus 4.6 in early access by feeding it into iterative planning loops they had already built around Claude. In Anthropic's February 9, 2026 article, Shopify Staff Engineer Paulo Arruda described asking the model to move something from one page into another menu item without specifying any details. He said it moved the item, created details he hadn't known he wanted until he saw them, and anticipated his next ask.